Priya, who manages a small IT services firm, glances at her technical approach and judges it "about ten pages." She also has the due time in her calendar but never noted whose clock it follows.

Neither habit passes the pre-submission check in the grant-rfp-writer skill, part of Anthropic's Small Business plugin. That check runs before anything is sent, and two of its seven points carry conditions. Page and format limits must be "measured not estimated." The deadline must be confirmed in the time zone of the solicitation, the document that invites the bid.

The skill gives reasons to be exact about length: over-length responses get truncated or rejected. For Priya, passing means counting the actual pages, checking details such as font, margins and file size against the stated constraints, and reading the due time in the zone the solicitation names.